Claap's plugin for Claude makes every recorded call searchable in two ways: semantically, meaning by the sense of a query, or by keyword. The calls come already labelled under four kinds of signal, which are pain point, objection, feature request and competitor mention. Claap's Claude marketplace listing presents this capability under the prompt "Ask what is being said."